Three teammates at a photo-backup startup disagree about how their bug-sorting agent should finish: one line, a label plus summary, or a full write-up. Nobody has a price for any option.

The final-answer instruction in the prompt sets that cost, and Anthropic measured it in August 2026 on a 20-issue triage job with Claude Sonnet 5, prompt caching on, averaging three runs per format. Going from a two-line answer to a one-line answer cut output tokens by 39% and cost per run by 13%. A memo with six headed sections used six times the output tokens of the two-line answer and cost 2.8 times the one-line answer.

Truncation played no part. `max_tokens`, the output cap, was 700 for the short formats and 3,000 for the memo, and no response reached it. The team should request the shortest format its readers can use and check label accuracy on its own issues.